**The earlier workspace: archive it last, or keep it**

The earlier workspace in a Linked billing move is the one that served as the app's default workspace, where requests with customers' own access tokens ran. Archiving it revokes its customers' OAuth tokens, so it comes only at the end, and only if the workspace is no longer needed. Two steps precede it once the change has reached `auth.claude.com`: refresh the tokens of every customer who has a refresh token, and have each customer without one approve again with the same scope. Linked billing is in beta on the Claude API.